**Q: We just made our skills repository private. What does the Managed Agents session need so it can still load them?**

It needs a token that can reach that repository. For a private repository, the `authorization_token` on the `github_repository` resource must have access to it. Java and PHP name the field `authorizationToken`; C# and Go name it `AuthorizationToken`. Claude Managed Agents (beta) uses the same personal access token flow here as for any repository mount, so skills need no separate credential. In Python, the resource entry looks like this:

```python
{
    "type": "github_repository",
    "url": "https://github.com/org/repo",
    "authorization_token": "ghp_your_github_token",
}
```

Pass that entry in the `resources` list of `client.beta.sessions.create`.